A sheet-music marketplace buys its Claude access through Google Cloud and wants a file-conversion agent to run commands on its own virtual machines. The developer plans to download a ready-made program, hand it a key and finish before lunch.

The plan needs two corrections. On Claude Models on Google Cloud (Anthropic managed), Anthropic operates Claude Managed Agents (beta), and a self-hosted sandbox there means writing your own worker rather than running a prebuilt one. The worker is the program that carries out the agent's bash and file tool calls on your machines and sends each result back. It authenticates with the platform's credentials, so no environment key is involved.

Self-hosted sessions on this platform also can't use memory stores. If the conversions don't have to happen on the marketplace's machines, a cloud environment avoids the worker altogether, because Anthropic runs the sandbox.